**Q: I'm new to the Anthropic Terraform provider and noticed `anthropic_beta_external_storage`. I assume that's a bucket Anthropic hosts for us?**

No, the bucket belongs to your organization. In the Anthropic Terraform provider, the `anthropic_beta_external_storage` data source represents a storage bucket in your organization's own cloud account. Anthropic's part is writing to it: from each workspace the storage is attached to, Anthropic writes inference data into that bucket.

The provider is installed from the source address `anthropics/anthropic`, which is its only official address. It is in public beta, and Anthropic warns that breaking changes may require updates to your configuration as development continues.